A systems administrator at a school district wanted to know whether a new server could talk to Claude. His plan was to fire off a quick request with no credentials, reasoning that a mere trial run should not need any setup.

That plan skips a requirement. A valid API key is needed to make requests to the Claude API, and a test request sent only to check connectivity is still a request to the API. The key therefore comes first. He logs in to his Claude Console account and creates an API key there. Then he uses that key to make the test request from the server, borrowing the example in Anthropic's Getting started documentation. Finally he checks whether the request was successful, for instance by examining the response status code, the response body and any error messages.